The number of credentials (secrets for outside services) that one Claude Tag Bundle can hold is capped. Once a Bundle is full, an attempt to add another through the beta Create Bundle Credential endpoint fails with a 400 status. No kind of request other than a create produces this failure. The response body names it in `error.details.error_code` as `credential_limit_exceeded`.